A backend engineer named Tomasz hears from a colleague that their company "has a deal where Anthropic keeps nothing." He is about to start using a second Anthropic product and has been assuming that the deal covers everything the company touches.

The arrangement his colleague means is a zero data retention agreement, which Anthropic has with some commercial customers. Which products such an agreement reaches is a separate question, and Tomasz does not need to guess at it. The Anthropic Privacy Center (privacy.claude.com) addresses it in its Commercial Customers collection, the part for the API, the Console, and the Team and Enterprise plans. The article is titled "I have a zero data retention agreement with Anthropic. What products does it apply to?"

Tomasz should read that article and look for the product he plans to adopt before treating it as covered.